The Interceptors Working Group of the Model Context Protocol (MCP) lists an accepted SEP (an MCP specification proposal) among the success criteria in its charter of 2026-04-21. That SEP has to define three things. The first is the interceptor primitive with its two types: validators, which inspect context and return pass/fail decisions, and mutators, which transform context payloads. The second is lifecycle event hooks, and the third is trust-boundary-aware chain execution. Among the active work items in that charter, SEP-1763: Interceptors was listed with Draft status, so the proposal was not yet accepted.